A lookup at a conference-badge software vendor returns true or false, depending on whether any field of a client record appears in Anthropic's CSV. One client shares a domain with a listed company, but a differently named business signed the contract.

That client isn't eligible through the list. Anthropic's eligibility list for zero data retention (ZDR) counts a match only when the matched company is the one holding the agreement with the vendor:

- **Domain matches:** eligible if the legal name on the list is that company; otherwise not eligible through the list.
- **Only the legal name matches:** eligible after the vendor verifies that it is that company.
- **Nothing matches:** not eligible through the list.

For end customers (client companies) who don't match, the vendor can still apply any criteria that Anthropic approved in writing.